**Writing a support runbook for EFS: what kinds of trouble should it cover?**

Hi all! I'm drafting internal notes before our platform starts offering Anthropic's Enterprise Frontier Safeguards (EFS) to customers, and I'd love to know how to organize the "something broke" chapter.

**Response:** Give it headings for refused changes, missing controls, and error codes. Those are among the problems that a platform offering EFS to its customers may need to troubleshoot.

For the error code heading, separate errors by the request that returned them. A 403 or 404 error while registering an organization webhook endpoint calls for the webhook registration fixes. A 404 error when you retrieve the user profile named by a status change event has a different meaning: that user profile was deleted. Organization webhooks exist only on Claude Platform.